Telling a deliberate pause from one caused by a failure takes a single lookup on the deployment. If someone called pause on a scheduled deployment in Claude Managed Agents (beta), the value reads `{"type": "manual"}`. If a failed run made the platform stop the cron schedule, the nested `error.type` matches the one on that deployment run. Once the deployment is unpaused, the value is cleared. All of this is held in `paused_reason`.